Seeing the first object arrive in the bucket doesn't clear a platform to switch on customer traffic right away. Say a platform holding its own bucket tests Enterprise Frontier Safeguards (EFS) on Claude Platform, and an object shows up under `safeguards-data/slab/` at 14:05. Real requests shouldn't go out before 14:15. The same holds for an object under `slab/`: the required pause after that first new object is 10 minutes.